Deploy verification is an example use of the API trigger on a Claude Code cloud scheduled task, a research preview feature. After each production deploy, the CD pipeline calls the task's API endpoint, which accepts an HTTP POST with a bearer token. The task then runs smoke checks against the new build, scans error logs for regressions, and posts a go or no-go to the release channel before the deploy window closes.